**My Claude-made widget on iPad has no Lock Screen version and nothing I can put in Control Center. Can I just ask Claude to add those?**

You can. On iPhone and iPad, if a widget made by Claude doesn't have a Lock Screen version or a control, ask Claude to add one. A control is what lets you run the widget's main action from a place such as Control Center. This guidance came in the December 21 update to the Claude changelog entry on Home Screen widgets, which also announced Lock Screen placement and running the main action from Control Center, a Lock Screen button, or the Action button.